**Postmortem: a prompt caching forecast that ran four times too high**

**Summary.** Our monthly forecast for a Claude Fable 5.2 agent reserved $320 for prompt cache reads. The real charge was $80.

**What happened.** The agent read 400 million tokens from the prompt cache during the month. The forecasting script priced a cache read at 10% of the base input price for every Claude model. Claude Fable 5.2 charges $8 per million tokens (MTok) of input, so the script assumed $0.80 / MTok. The actual cache read price on Claude Fable 5.2 is $0.20 / MTok, which is 2.5% of $8.

**Root cause.** No single percentage covers all Claude models.

| Cache read, as a share of base input price | Models |
| :-- | :-- |
| 2.5% | Claude Fable 5.2, Claude Mythos 5.2, Claude Fable 5.1, Claude Mythos 5.1 |
| 5% | Claude Opus 5.6, Claude Opus 5.5, Claude Sonnet 5.6, Claude Sonnet 5.5 |
| 10% | Other models |

**Fix.** The Python script now holds explicit Claude Fable 5.2 rates in dollars per MTok.

```python
fable_5_2 = {
    "input": 8.00,
    "output": 40.00,
    "cache_write_5m": 10.00,
    "cache_write_1h": 16.00,
    "cache_read": 0.20,
}
print(400 * fable_5_2["cache_read"])  # 80.0
```

**Found during review.** The old script had one rate for cache writes, but Claude Fable 5.2 has two: $10 / MTok for a 5-minute write and $16 / MTok for a 1-hour write. It also billed our nightly Batch API job at the full $8 and $40. Batch requests take 50% off both input and output, which makes those rates $4 and $20 per MTok on Claude Fable 5.2.